Midway through a chat, a travel app wants to switch Claude from trip-planning instructions to booking instructions and add a reservation tool. The developer's attempt is rejected by the SDK. The app runs on the message thread helper, which manages the beta Messages API feature that keeps a conversation on the server and sends `system` and `tools` only in the first, create request. Once a thread has a response, the helper refuses any turn that changes either field. There are two routes. One is to start a new thread from the existing thread's `params`, with the new values. The other is to `fork` the thread and `update` the fork before its first turn. Both send the whole conversation in a new create request. On models including Claude Opus 5.6, the change invalidates earlier `thinking` and `redacted_thinking` blocks and can return a 400, so those blocks should be left out by removing them from the params' `messages`.